`onAuthenticationReturn(AuthResult ret)` is the method through which an authentication listener for the Zoom Meeting SDK for Windows receives its result. The listener is a class derived from `IAuthServiceEvent`, and a value of `AUTHRET_SUCCESS` means authentication succeeded. In the Zoom plugin skill's example, success invokes a stored completion callback, `onAuthComplete`, which goes on to join the meeting:

```cpp
void onAuthenticationReturn(AuthResult ret) override {
    if (ret == AUTHRET_SUCCESS && onAuthComplete) {
        onAuthComplete();
    } else {
        std::cout << "Auth failed: " << ret << std::endl;
    }
}
```